**When a web tool call returns a placeholder instead of its result**

In the Claude Agent SDK for TypeScript, a WebSearch or WebFetch call can make way for an urgent message from the user and deliver its content one or more turns afterward. Since release 0.3.287, the `tool_use_result` for that call has been `{ detachedToolCall: true }`. This followed a change in 0.3.286, when urgent user messages stopped ending the current turn: they joined it, while in-progress shell commands, agents and MCP calls went to the background. The message setting behind both behaviors is priority `now`.